**Q: We let a bot bump our dependencies automatically. Could an Anthropic SDK or `ant` CLI bump alter data from the Claude Enterprise Plugins API with no change in our code?**

Yes, in the `content_scan.reason` field of a plugin. Its spelling depends on whether the request includes this beta header:

```http
anthropic-beta: ce-plugins-2026-09-01
```

With the header, values use hyphens, as in `credential-exposure`. Without it, they use underscores, as in `credential_exposure`. Certain SDK and `ant` CLI releases attach the header automatically, so moving to a release that doesn't attach it changes the strings you receive, and an exact match on the hyphenated form stops matching. Accepting both spellings protects that comparison.